A developer's Go scheduling tool has Claude book meeting rooms, with an office manager approving each booking. Having added the approval step, he is tidying the code and considers removing the cap on how many rounds the automatic loop may take, reasoning that a human is now in control.

The cap should stay. In the Anthropic Go SDK's beta tool runner (`BetaToolRunner`, package `toolrunner`), the setting is `MaxIterations`, and it bounds the tool-use loop. The approval gate does a different job. It sits in the tool's handler and blocks one piece of work by returning an error, which goes back to Claude as a `tool_result` with `is_error: true`. That refusal decides the fate of a single booking, while the limit on the loop as a whole comes from `MaxIterations`. He keeps `MaxIterations` set alongside the gate.